RingCentral with Claude for Small Business turns an after-hours voicemail or chat message into a qualified lead with a reply drafted by morning, according to a partner statement, which adds that every RingCentral customer gets this. Apollo's GTM (go-to-market) engine is described in its own partner statement: the owner describes once who they sell to, and the engine builds a ranked prospect list and drafts outreach for the owner's approval.